**How do I force a server cert renewal by hand on a Helm install of the Claude Enterprise MCP tunnel?**

If the tunnel's setup component issues the certificate, create a one-off Job from the renewal CronJob, wait up to 120 seconds for it to complete, read its log, and delete it:

```bash
kubectl -n mcp-tunnel create job renew-now --from=cronjob/mcp-tunnel-cert-renew
kubectl -n mcp-tunnel wait --for=condition=complete job/renew-now --timeout=120s
kubectl -n mcp-tunnel logs job/renew-now
kubectl -n mcp-tunnel delete job renew-now
```

The commands use the default name `mcp-tunnel`, so swap in your own install name if it differs. Should the last setup run have failed, run setup again before creating the Job. A certificate that you issue yourself isn't renewed this way.